`engineering/.claude/settings.local.json` is the local settings file that personalizes Anthropic's knowledge-work engineering plugin. The user creates it, and if it is not configured, the plugin asks for the information interactively. The example file has seven fields:

```json
{
  "name": "Your Name",
  "title": "Software Engineer",
  "team": "Your Team",
  "company": "Your Company",
  "techStack": ["Python", "TypeScript", "PostgreSQL", "AWS"],
  "defaultBranch": "main",
  "deployProcess": "canary"
}
```